**Applying the old returns diff today**

Someone applying the recorded returns-fold change to the current Tamberwick Home example will find that the application portion goes in but the test hunk fails to apply, since `tests/test_kit.py` has been updated since then. New runs also look different: a `run.json` appears next to the results, and `compare.py` gives fuller output. These differences separate today's single-agent-loop-kit (`anthropics/single-agent-loop-kit`) from the version used on 2026-10-08 for the run recorded in `fold-returns.diff`.